Every remaining miss in a crossword-hint generator on the Claude API looks different: a hint that gives away the answer here, a wrong letter count there. Its developer considers making the next prompt edit longer and longer until the score finally moves.

This pattern has a name in eval hill-climbing, the loop of running an eval, changing the app and rerunning it: a stall. A fix can gain only what its failing cases lose, and a gain smaller than the noise floor (the score's chance variation) is kept or reverted largely by luck. When no single behavior loses enough to clear the floor, inflating the change is the wrong response.

The right move is to categorize the failures now, without spending a round on the padded edit. That round's status message also offers the user more reps or more cases.